Key disabling is not a way to cut Anthropic off from a customer-owned Google Cloud bucket in Enterprise Frontier Safeguards (EFS, in beta). With the bucket's encryption key disabled, Anthropic's accounts can still list objects and delete them. When you stop using the bucket, remove Anthropic's grants instead, through a `terraform destroy` that targets only the `google_storage_bucket_iam_member` resources, after your Anthropic account team confirms that Anthropic has stopped using the bucket.